AdWhispr Ads is a plugin listed in the Claude marketplace. Its listing describes two jobs: it gives Claude competitor ad intelligence, and it gives Claude campaign execution. On the intelligence side, the plugin researches any brand's live Facebook and TikTok ads and finds the user's real competitors. On the execution side, it launches advertising campaigns on Google, TikTok, and Meta, and the user does this from chat.